**The reload log line and its 2-minute window**

`TLS certificate reloaded` tells you that the proxy of a Claude Enterprise MCP tunnel has loaded your renewed server certificate. It shows up in the `mcp-proxy` log within 2 minutes after the new `tls.crt` and `tls.key` are written. Look for it on each install, not only one. There is a single exception on Helm: when the pods are in `Init`, delete them so that they restart, and leave out this log check.